**The `drop_block` test needs a platform that offers the controls**

The `drop_block` test opts a replayed request into the preserved-thinking check so that reasoning invalidated by a history edit is dropped and can be counted. It does not apply on a platform that lacks the preserved-thinking controls. An app there, running a model such as Claude Fable 5.2, can still receive a 400 from the check when it replays thinking blocks over edited history. The recovery is strip-and-retry: remove the thinking, send the request again, and both record and persist the strip.